Andre manages a bicycle repair shop and bought his Claude subscription on an Android phone through the Google Play Store. A friend with an iPhone told him that people who pay through an app store can't turn their account into a team account without cancelling and waiting. Andre is about to cancel.

That advice describes Apple App Store subscriptions, not his. Subscriptions purchased through the Google Play Store are eligible for an in-place upgrade to the Claude Team plan. In-place means that the existing organization is upgraded, its organization ID stays the same, and some content carries over.

With the account on his work email, Andre signs in, visits claude.ai/upgrade and follows the steps. Paused plans and plans using unsupported currencies get a separate Team plan with a new organization ID instead. Content moved into an organization can't be moved back to a personal account.